A florist chain connects Claude agents to two internal MCP servers through separate private links, one for the wholesale depot and one for the shops. The developer worries that colleagues will choose the wrong link when configuring an agent, and wonders whether a memorable web address would help.

For MCP tunnels, a research preview feature of Claude Platform, the name does that job. It is a required field in the Claude Console's **Create tunnel** dialog box, and it identifies the tunnel in the tunnel list, on the detail page and in the agent MCP server picker. Names such as "Depot stock" and "Shop orders" tell colleagues which is which.

The address is not something the developer enters. Each tunnel is automatically assigned a domain of the form `abcd1234.tunnel.anthropic.com`.